Status `404` covers both authentication and availability on the Compliance API endpoints of the Access Transparency transparency log (beta). It is returned when the request carries no key, or a key that is neither a Compliance Access Key nor a Console Admin API key. For a valid key, it means there is no log that key can read or the requested position is unavailable. By design, three no-log cases look alike: the organization is outside the key's scope, it does not exist, or its log has not been created yet.